**Q: Who at Optiver gets to use Claude? I'm wondering how it spread past the engineering teams.**

Every employee does. The trading firm Optiver opened agentic AI tools, including Claude, to all of its staff, according to Anthropic's case study. To support that, the firm has AI champions who help colleagues find uses for the tools and build skills.

Michael Lepa, Optiver's Head of Technology Ecosystem and Innovation, described the effect this way: "It allowed people to adopt the same tooling that developers were using."